**Why clearing context produces another session record**

A user who clears the context in a Claude client on their machine shows up in the Compliance API (Claude Enterprise only) with an additional session, just as if they had opened a fresh conversation. This happens because the API keeps one local session record per client session ID. Code that stores or compares these records should not parse their identifiers or rely on their shape, since Anthropic may alter the format without announcing it. The field to handle as an opaque string is `id`.